Elena writes grant applications for a nonprofit and keeps adding advice to the skill she built, assuming the agent skims only the paragraphs it needs. That assumption is wrong for the main file. Agent Skills use progressive disclosure, loading detail in levels as a task demands it, and the second level is the instructions. When the agent activates a skill, it loads the full body of `SKILL.md`, the Markdown that follows the frontmatter. The recommendation is to keep that body under 5000 tokens. The figure is recommended rather than required, but every paragraph Elena adds is loaded on each activation. Her notes on individual funders would do better in separate files, which the agent loads only when they are required.